Marcus, a freelance developer, has inherited a client's GraphQL API. The data types are laid out awkwardly, some requests run slowly, and he has little GraphQL experience. He works in Claude Code and wants a plugin that deals with how to do GraphQL well, beyond the handling of individual tools.

Apollo Skills fits that description, going by its Claude marketplace listing. The plugin provides Apollo GraphQL agent skills for Claude Code, and the listing says it "Covers schema design, query optimization, and GraphQL best practices."

Each of those topics lines up with one of his problems. Schema design concerns the awkward types, query optimization concerns the slow requests, and GraphQL best practices address his inexperience. The coverage is the listing's own claim, and Marcus can check it by opening claude.com/marketplace/plugins/apollo-skills and following the "View source" link to the plugin's source.